While reviewing a retailer's workbook, a banking vice president notices a store count with a dollar sign, a margin shown as 0.15 and a loss written with a minus sign. He wants one standard to hold the file against. Step 5.2 of the datapack-builder skill, which belongs to the investment-banking plugin in Anthropic's financial-services GitHub repository, supplies format consistency checks for data packs, its standardized Excel workbooks.

Financial data, meaning figures that measure money, carries $ signs. Operational data, meaning counts of things such as stores, carries no $ signs. Percentages display as 15.0%, not 0.15. Negative financial numbers use parentheses, as in $(123.0) rather than -$123. Headers are bold and left-aligned, numbers are right-aligned, and years are stored as text, which prevents Excel from inserting a comma into them.